# Worked Example: Projects and Accounts on Bedrock with the Anthropic Terraform Provider

A team manages an `anthropic_beta_bedrock_agent` through the Anthropic Terraform provider (public beta), using Claude Managed Agents on Amazon Bedrock.

```terraform
provider "anthropic" {
  platform       = "bedrock"
  aws_region     = "us-east-1"
  aws_account_id = "123456789012"
}
```

The block has no `workspace_id`. On Bedrock that argument is the Amazon Bedrock project ID, and `default` is used when it is unset. One engineer adds `workspace_id = "default"` for clarity, and the edit changes nothing. Removing it later would change nothing either.

Next, the team wants the agent in the project `proj_example`. A resource can't move to another project, just as it can't move to another platform, organization, cloud account, or region. The team can recreate the agent in the new project, or run `terraform state rm` on it and import one that already exists there.

Suppose the `proj_...` ID names a project that doesn't exist. The provider doesn't check for the project. A run that reads or deletes a resource stops with `Cannot tell whether the resource exists` and keeps the resource in state. The same message appears if the AWS account doesn't have Claude Managed Agents in `aws_region`.

Finally, a colleague runs with credentials from a different AWS account. The provider stops, because they don't match `aws_account_id`, an argument required on both `aws` and `bedrock`. Setting it to `unchecked` skips the check, but the provider then can't tell whether a resource belongs to another AWS account. On `aws`, using an API key requires `unchecked`.